Prompt caching in the Claude Messages API is opt-in, and mid-conversation system messages save cache work only when it is turned on. A request needs a `cache_control` field, either automatic (top-level) or an explicit breakpoint. Once caching is enabled, appending a `"role": "system"` entry to `messages` on a supported model such as Claude Opus 5.6 keeps the already-cached turns byte-identical, so that request reads them from cache. With no `cache_control` at all, nothing is cached, and each request is charged the regular input token price for the full conversation.